A meeting-notes product wants to hand its agent a long transcript at startup, one message per speaker turn, preceded by a system-level note on formatting. The developer needs to know what the opening batch may hold.

When a Claude Managed Agents session is created, its `initial_events` array carries the events to process first. Two event types are allowed there, `user.message` and `user.define_outcome`, and the array is capped at 50 events. A transcript with 80 turns therefore has to be merged into fewer messages, or the remainder sent after creation.

The formatting note cannot go in as a `system.message`. A scheduled deployment's `initial_events` accepts that type, but a session's does not. The developer can place the note in the agent's `system` prompt, or override `system` for this session alone through the `agent_with_overrides` form of the `agent` field.